**Several people using my Claude Code plugin never set up an SSH key for GitHub. Do they need anything special to get the older release I tagged for them?**

They may need one environment variable. Claude Code v2.1.323 or later looks up git tags to find an earlier plugin release when the user's version is outside the newest release's `engines` range. If your plugin's source is written as `owner/repo`, or it is a relative path in a marketplace that was added in `owner/repo` form, tell users with no GitHub SSH key to set this:

```bash
CLAUDE_CODE_PLUGIN_PREFER_HTTPS=1
```

With that variable set, the tag lookup for the earlier compatible release uses HTTPS.